About ±14 points of uncertainty comes with a pass/fail eval that runs 25 cases twice each, and about ±7 points remains when 100 cases are run twice each. Quadrupling the cases halved the figure because it follows roughly `1/sqrt(n·R)`, with n as the case count and R as the repetitions per case. Anyone comparing Claude API prompts or models on a pass-rate metric can use this rule of thumb to estimate the eval's noise floor.